Searching clinical trials from Claude Code begins outside it: the connection is made first in Claude. Claude Code must then be signed in to that same Claude account, and `/login` switches accounts when a different one is active. After a restart of Claude Code, `/mcp` brings up a list with a claude.ai section. An entry missing from that section can be looked for by choosing Show unused connectors at its end. The entry to look for is the ClinicalTrials.gov connector.